The data-visualization skill in the Data Analyst plugin of Anthropic's anthropics/knowledge-work-plugins repository has two recommendations about KPIs (key performance indicators). For performance versus a target it names the bullet chart as best and allows a gauge as the alternative, but only for a single KPI. To present multiple KPIs at once, the skill prefers small multiples and lists a dashboard with separate charts as the alternative.